**Can Claude Code tell what else a change will affect?**

Anthropic says so in its Code Modernization Playbook, which names Claude Code as an example of an advanced agentic coding tool with deep codebase awareness. The playbook describes such tools as able to trace execution paths through multiple files and frameworks, following how code runs from one part of a system to another. From that tracing they understand how a change propagates through the system, and they can identify potential impacts before those impacts turn into problems. The playbook presents this under deep codebase awareness, one of the capabilities it recommends assessing when picking a tool to modernize legacy code.